Someone holding a pre-trained reference model who wants to map a query dataset to that reference is directed by the scvi-tools skill, in Anthropic's bio-research plugin, to `references/scarches_mapping.md` and the scArches method. A different need, cell type deconvolution of spatial data, has a separate answer in the same decision tree: the file `references/spatial_deconvolution.md` and the DestVI model.